**The `display` field of `ThinkingConfig`**

`display` is an optional field on the `adaptive` and `enabled` forms of the TypeScript Agent SDK's `ThinkingConfig`. It sets whether thinking text comes back `"summarized"` or `"omitted"`. The API default on Claude Opus 4.7 and later is `"omitted"`, so `"summarized"` must be set to get content in `thinking` blocks. On providers such as Amazon Bedrock and Google Cloud's Agent Platform, Claude Code doesn't pass `display` for earlier models it recognizes: Opus 4.6, Sonnet 4.6, Haiku 4.5 and earlier use their default.

```typescript
const config: ThinkingConfig = { type: "adaptive", display: "summarized" };
```